# Troubleshooting: Plugins API metadata does not match `plugin.json`

This entry applies to the Plugins API for Claude Enterprise organizations. A plugin declares `name`, `displayName`, `description`, and `version` in its manifest, `.claude-plugin/plugin.json`. The plugin object does not always repeat those values as written.

**`display_name`, `description`, or `manifest_version` is `null`.** Each reads `null` if the served version, the one members receive, declares no such value.

**The values differ for a plugin synchronized from Git.** Such a plugin also has an entry in `marketplace.json`, the file listing the marketplace's plugins. The entry sets `name` and can set the other three values too. Compare against it before reporting a bug.

**`manifest_version` lost its first letter.** One leading `v` or `V` is dropped, so a declared `"v1.4.0"` is returned as `"1.4.0"`.

**`manifest_version` is `null` although a version was declared.** Check these causes:

- After the prefix is removed, the first character is not a digit, as in `"latest"`.
- There are more than 64 characters.
- A character is not an ASCII letter, a digit, `.`, `+`, or `-`.
- The `version` was not recorded for that plugin version.

The `version` value never causes an upload to be refused, and two versions can share one `manifest_version`.

**`description` is unexpectedly long.** It can be the full description of one of the plugin's skills instead of the manifest's. In that case it can exceed the 500 characters allowed in an uploaded manifest and differ from the downloaded `plugin.json`.

**`name` changed, or appears twice.** Members can rename their own plugins in claude.ai, while names of organization-owned plugins are fixed. Uniqueness holds per marketplace, so repeats across the organization are normal.